**Q: Do I call `Accumulate` once after a Claude stream ends, or somewhere else? Using Go.**

Call it inside the loop, once for every event. In the Anthropic Go SDK, `message.Accumulate(event)` folds a single stream event into a message, so the message is built up as events arrive. Start from an empty `anthropic.Message{}` declared before the loop:

```go
message := anthropic.Message{}
for stream.Next() {
	event := stream.Current()
	err := message.Accumulate(event)
	if err != nil {
		panic(err)
	}
}

if stream.Err() != nil {
	panic(stream.Err())
}
```

Here `stream` is the value returned by `client.Messages.NewStreaming`. `Accumulate` returns its own error, which you check on each iteration, while `stream.Err()` is checked once after the loop.